**Q: I'm curious what memory tool calls look like over a real session. Which commands came up in Anthropic's cookbook example?**

Three commands appeared in the Claude Cookbook run (March 20, 2026) that combined tool-result clearing, compaction and the memory tool on the Claude API. The memory tool lets an agent keep notes in persistent external storage, here the `/memories` directory.

- `view` was used on the `/memories` directory at turn 1 and on the file `/memories/batch1_notes.md` at turn 6.
- `create` wrote `batch1_notes.md` at turn 3, `batch2_notes.md` at turn 7 and `comparative_summary.md` at turn 8.
- `str_replace` updated `/memories/comparative_summary.md` at turn 12.

This list covers what the research agent called in that one session, which ran with the betas `context-management-2025-06-27` and `compact-2026-01-12`.